Ownership and authority are the first things that DMCA §512(f) cases examine, according to Anthropic's ip-legal plugin, so they need to be recorded clearly before a takedown notice is drafted. Claude therefore asks the sender whether the work is owned outright or under an exclusive license with takedown authority, and whether the use, or a broader one, was licensed in the past. It also collects a title or description and any US Copyright Office registration number and date. These questions form Step 1 of send mode in `/ip-legal:takedown`, from the claude-for-legal repository.